**Q: I saw the phrase "Chief of Staff as a Service" tied to monday.com and have no idea what it covers. Can you explain?**

It is monday.com's label for the team of agents it mapped for the executive office, listed in an August 2026 claude.com article. The team has three members. The Operator Agent books meetings, preps briefings, converts decisions into tracked tasks, and monitors priorities. The Org Health Agent scans for revenue risks, cost leaks, and failing initiatives. The Strategy Consultant Agent identifies growth opportunities and generates action plans. monday mapped similar agent teams for IT, HR, and marketing workflows.